**Q: Connecting our AI pilot to legacy systems is taking longer than we planned. I'm thinking it's acceptable to move things between systems by hand for now. Is that reasonable?**

A: Yes. Anthropic's Enterprise AI Transformation Guide says integration complexity with legacy systems frequently exceeds initial estimates, and it advises building in technical flexibility. That means starting with manual handoffs between AI and existing systems if necessary, then automating the connections as the pilot proves its value. The guide states the principle directly: "Perfect integration shouldn't block initial learning."